**Specifying an address and transport for a directly named MCP server**

When you point the MCP (Model Context Protocol) Inspector at one server directly instead of using a server file (an ad-hoc target), two options describe the connection. The address of an SSE or HTTP server goes in `--server-url <url>`. The transport, one of `stdio`, `sse`, or `http`, goes in `--transport <type>`. Any of the three clients (web, CLI, TUI) offers them, though neither option applies to servers from `--catalog` or `--config` files.